# One byte, many failures: leaf versions in the Access Transparency log

Every Access Transparency event (`anthropic_access` or `cmek_preserve`) recorded after an organization's transparency log was created becomes a leaf of that log's Merkle tree. The log is in beta. A leaf entry begins with a single byte, the leaf version, which states which set of event fields the leaf commits to. Several versions can coexist in one log.

Operators do not record which version belongs to which event. A verifier rebuilds the candidate entries for an event and accepts the event when its inclusion proof, the hashes linking a leaf to the signed root hash, matches one candidate. This only works if the verifier can build the newest version the log writes. For `axt-verify`, Anthropic's open-source verifier, that depends on the installed release.

Two exit status `1` results involve leaves, and they have different causes.

**The leaf cannot be rebuilt at all.** The event itself is malformed: a documented field holds something other than a string, a field name occurs twice, or `type` is missing or is an unrecognized variant of an Access Transparency type.

**The proof does not reproduce the signed root hash.** This can be a security finding, but an outdated release reports the same result for each event whose leaf uses a version it does not rebuild. Those failures disappear under a release that handles the version.

The telltale pattern for the outdated release is all new events failing together. In that case, check whether the release is the newest. If it is older, duplicate the state file (the `--state` file where `run` records its checkpoint and progress), keep the duplicate and the output, and point the newest release at the original file. Failures on a release that was already newest, or failures that remain after upgrading, are a security finding.